Agent Skills cannot be used on a Claude deployment that is hosted on Azure in Microsoft Foundry. The same holds for code execution, programmatic tool calling and the Files API. All four are available when the deployment is hosted on Anthropic, meaning the Anthropic-operated service runs on Anthropic infrastructure. You select the hosting option while configuring the deployment, so a workload that relies on any of these features needs the Anthropic-hosted version. A request that uses one of them against an Azure-hosted deployment is rejected with `400 Bad Request`, and that rejection is by design.